**`domain_claim_deadline_updated` (Claude Compliance API)**

`domain_claim_deadline_updated` is an activity type returned by `GET /v1/compliance/activities`, the activity feed of the Claude Compliance API. It records that Anthropic staff or an automated process moved the migration deadline of a pending domain claim. The claim is identified by `domain_claim_id`, such as "dclm_01Ab...". The `action` field is `"extended"` when the deadline moved later, `"shortened"` when it moved earlier, or `"unspecified"`. Two optional date-time fields, each of which can be null, hold the dates: `previous_deadline_at` is the deadline before the change, and `deadline_at` is the deadline after it.

```json
{
  "type": "domain_claim_deadline_updated",
  "domain_claim_id": "dclm_01Ab...",
  "action": "extended"
}
```